`client.beta.organization.rbac_roles.retrieve()` fetches exactly one custom role in the Python SDK, taking the role's ID as its argument. It corresponds to `GET /v1/organizations/rbac_roles/{rbac_role_id}` in the Admin API, an endpoint that exists only for Claude Enterprise organizations. The key must be allowed to read roles, which the `read:members` scope provides.

```python
client = anthropic.Anthropic()

role = client.beta.organization.rbac_roles.retrieve("rbac_role_01CdEfGhIjKlMnOpQrStUv")

print(f"display_name: {role.display_name}")
```